Three volunteers at a community repair café bring three different laptops, one Mac, one Linux machine and one Windows machine, and wonder whether only one of them can set up the small ESP32 boards on the table. Any of the three will do. The workflow of the m5-onboard skill, which ships in the cwc-makers plugin in the anthropics/claude-plugins-official repository, runs on macOS, Linux and Windows.

The skill's description also says when it applies. It is meant to be used whenever a user plugs in an M5Stack or ESP32 board, or wants to flash, provision or reset one. A volunteer who prefers a short trigger can simply say "m5-onboard go". Once in use, the skill detects the device on USB, flashes UIFlow 2.0 firmware and installs the Claude Buddy MicroPython app bundle.